**Get Token Usage Over Time (Legacy)**

Get Token Usage Over Time belongs to the Claude platform's beta organization Analytics API and is labeled Legacy. The request uses GET and the `usage_report` path:

```
GET /v1/organizations/analytics/usage_report
```

What comes back is token usage over time across a date range. It measures tokens rather than dollars; cost over time has its own endpoint, `/v1/organizations/analytics/cost_report`, which also carries the Legacy label.